**The verifier cannot write its output, or cannot load its input**

Suppose the location for the state file or the `--save` checkpoint file rejects writes during a check of Anthropic's Access Transparency transparency log (beta). The run counts as incomplete, and `axt-verify` returns `3`. Compare a state file that is unreadable or was created for a different organization's log origin: that is a configuration error, returned as `2`. Leaving `ANTHROPIC_COMPLIANCE_ACCESS_KEY` unset, dropping a flag or malforming one also ends in `2`.